`"us-east-1"` hardcoded into `aws_region=` reproduces the implicit default that Bedrock clients had on 0.x of the `anthropic` Python SDK. It silences the missing-region `ValueError` of `AnthropicBedrock` on 1.x, yet it is the right edit in only one case: the application's owner has confirmed that the old default was the region actually in use. If that is unknown, the call site is recorded as needing `aws_region=` or `AWS_REGION`, and no region is invented.

```python
# Only after confirming the app ran on the old default
client = AnthropicBedrock(aws_region="us-east-1")
```